**Should my onboarding script assume nothing was created when Set Up Slack Channel returns a channel setup error?**

No. In the Claude Tag API, which is in beta for Claude Enterprise organizations only (header `anthropic-beta: experimental-claude-tag-2026-10-21`), a setup request does two things in order: it sets the Slack channel up, and then it applies the settings you sent. A channel setup error means that the first step succeeded and the second didn't.

Have the script read two fields. `error.details.slack_channel_id` holds the new channel's ID, and `error.details.error_code` names the cause. Watch for `slack_channel_set_up_settings_conflict` (status `409`): an overlapping change might have removed or replaced the channel, so in that case the returned ID can't be relied on.